**Clarity and legibility guidelines for Claude vision**

The clarity and legibility guidelines for Claude vision, the image input feature on every Claude model including Claude Opus 5.6, ask two things of an image. It should be clear, without heavy blur or pixelation. Any text that matters to the task should be readable and large enough. The text guideline carries a caution: cropping away key visual context only to make the words bigger should be avoided. A chart's axis labels, for example, should stay in frame together with the chart they describe.